**Briefing: error codes and cache miss reasons in the Claude Messages API**

Three groups of types in the Claude Messages API give names to problems: one for code execution errors, one for compaction errors and one for cache misses. Each group is built differently, so code that handles them needs to know which form it is reading.

**Code execution errors: four strings.** `CodeExecutionToolResultErrorCode` is a single type whose value is one of `"invalid_tool_input"`, `"unavailable"`, `"too_many_requests"` or `"execution_time_exceeded"`.

**Compaction errors: nine objects.** Each compaction error has its own error-details object, and each object has an `error_code` field fixed to one value.

| Object | `error_code` |
|---|---|
| `CompactionBlockAmbiguousErrorDetails` | `compaction_block_ambiguous` |
| `CompactionBlockMisplacedErrorDetails` | `compaction_block_misplaced` |
| `CompactionContentMismatchErrorDetails` | `compaction_content_mismatch` |
| `CompactionIncompleteTurnErrorDetails` | `compaction_incomplete_turn` |
| `CompactionNothingToSummarizeErrorDetails` | `compaction_nothing_to_summarize` |
| `CompactionSignatureInvalidErrorDetails` | `compaction_signature_invalid` |
| `CompactionTooManyToolReferencesErrorDetails` | `compaction_too_many_tool_references` |
| `CompactionToolChangesMismatchErrorDetails` | `compaction_tool_changes_mismatch` |
| `CompactionUnavailableErrorDetails` | `compaction_unavailable` |

**Cache misses: six types.** `CacheMissReason` is a union, a type that takes one of several alternatives, and it has six members. Three of them are `CacheMissModelChanged`, `CacheMissSystemChanged` and `CacheMissToolsChanged`.

Two of these values are easy to confuse. The bare string `"unavailable"` belongs to the code execution set, while `compaction_unavailable` is the `error_code` of a compaction object. All nine compaction codes begin with `compaction_`, and none of the four code execution codes has that prefix.